**Q: I'm new to Claude plugins. We have plenty of brand material but no style guide. Which skill in Brand Voice makes one, and what would I ask for?**

The skill you want is guideline-generation, one of three skills in the Brand Voice plugin in the Claude marketplace. It generates, creates or builds brand voice guidelines from source materials. Its description says it should be used when a user asks to "generate brand guidelines", "create a style guide" or "extract brand voice". Applying the finished guidelines to new content is handled by another skill, brand-voice-enforcement.